Comparing her old workspace with her moved projects in Claude, a postdoc notices her bookmarks are gone, an earlier draft of a figure is missing, and the code Claude ran no longer appears in the conversation.

Some items from the standalone Claude Science app stay where they are: older versions of files, files that look like credentials, files she hid, bookmarks, side chats, unsent comments, other tools' results, helper agents' replies and earlier versions of edited messages. If she still has app access, she should copy any bookmark, side chat or comment text she wants.

The code is mostly still there. Most code Claude ran comes over as separate files in the project, with what it printed, and doesn't show in chats. With HIPAA compliance enabled, the printed output doesn't come over unless something moved repeats it.